Retrying failed launches makes the developer of a catering-order planner nervous. Each job opens with five messages covering menu, headcount, venue, timing and staffing. If the fourth is malformed and she fixes it and resends, will the agent have a half-briefed twin already working from the first three? Claude Managed Agents (beta) rules that out for validation failures. The five messages travel in `initial_events`, the optional array of events passed when a session is created, and validation of that array is all-or-nothing. When any one event fails validation, the entire create request is rejected and no session is created.

After such a rejection she has nothing to find or remove. She corrects the bad event and submits the complete list of five again in a new create request, rather than only the events from the fourth onward.